**Q: My FastMCP prompt function in Python receives a `doc_id` argument. What goes in the body so the value ends up in what Claude reads?**

Build the text with an f-string that interpolates the parameter, wrap the text in `base.UserMessage`, and return it inside a list. A prompt on an MCP (Model Context Protocol) server always hands back a list of messages, so the brackets matter even for one message.

```python
from mcp.server.fastmcp.prompts import base

def format_document(
    doc_id: str = Field(description="Id of the document to format"),
) -> list[base.Message]:
    prompt = f"""
Your goal is to reformat a document to be written with markdown syntax.

The id of the document you need to reformat is:

{doc_id}
"""

    return [
        base.UserMessage(prompt)
    ]
```

The `{doc_id}` placeholder is replaced with the argument's value, and the finished text becomes a user message that can be sent straight to Claude.